**Worked example: a viewing dashboard for environments on Claude Platform on AWS**

A team wants a dashboard that shows environments, their work, and account usage and cost on Claude Platform on AWS. It should change nothing. The task is to derive the IAM actions (service prefix `aws-external-anthropic`) panel by panel.

The environment panel lists everything with `GET /v1/environments`, which maps to `ListEnvironments`. Opening one entry calls `GET /v1/environments/{id}` and needs `GetEnvironment`.

The work panel adds no permission. `GetEnvironment` already covers `GET /v1/environments/{id}/work`, the single item at `/work/{work_id}`, and `/work/stats`.

A teammate suggests refreshing the panel from `GET /v1/environments/{id}/work/poll`. That route looks like a read but belongs to `ProcessEnvironmentWork`. Granting it would also authorize `POST /v1/environments/{id}/work/{work_id}` and the `ack`, `heartbeat` and `stop` routes beneath it, so the team rejects the idea.

The spending panel uses two more actions: `ListAccountUsage` for `GET /v1/organizations/analytics/usage` and `ListAccountCost` for `GET /v1/organizations/analytics/cost`.

The final list has four entries:

```text
aws-external-anthropic:ListEnvironments
aws-external-anthropic:GetEnvironment
aws-external-anthropic:ListAccountUsage
aws-external-anthropic:ListAccountCost
```

Four write actions stay out: `CreateEnvironment` (`POST /v1/environments`), `UpdateEnvironment` (`POST /v1/environments/{id}`), `ArchiveEnvironment` (`POST /v1/environments/{id}/archive`) and `DeleteEnvironment` (`DELETE /v1/environments/{id}`). Every request the dashboard sends is a CloudTrail Data event, since environment routes and both analytics routes carry that type.